Reviewing a pull request, Yuki notices that a lookup of the team's bucket record at Anthropic sets no beta header. She asks whether the author forgot one, and how another value could be added if it were ever needed.

Nothing is missing. The `anthropic_beta_external_storage` data source in the Anthropic Terraform provider (public beta), which reads External Storage, always sends `efs-2026-10-01` in the `anthropic-beta` header. Its one optional argument, `betas` (List of String), adds values on top of that one and on top of the provider's own `betas`:

```hcl
data "anthropic_beta_external_storage" "main" {
  external_storage_id = "estrg_..."
  betas               = ["..."]
}
```

The header for this data source therefore combines three things: `efs-2026-10-01`, the provider's `betas`, and the data source's `betas`. Yuki can approve the lookup without `efs-2026-10-01` written anywhere in it.